Two readings from a Claude API response belong side by side when you debug prompt caching. One is `usage.cache_read_input_tokens`, which falls to zero when the cache is missed. The other tells you about request structure, meaning where this request diverged from the previous one, regardless of what the cache did. That second reading is the `diagnostics` field produced by cache diagnostics, and because it does not depend on an actual hit, you combine it with the usage count.